**Pairing refused: already connected to a different organization**

If Claude Tag rejects an attempt to pair a Slack workspace because it is already connected to a different organization, another Claude organization still holds the link. The fix lies with that organization: one of its Owners has to disconnect the workspace pairing before the new organization can take it. Control shifts along with the pairing. Once it has moved, the former organization's admins can edit their settings, but those edits stop reaching the workspace.